**Question:** Surely an admin key can do everything? Mine came from Claude Console and reads the Compliance API Activity Feed fine, yet the file endpoints refuse it. Can I add a scope to it?

**Answer:** No, a Console Admin API key can't hold the scope you're missing. The Compliance API's content and directory endpoints, such as chats, files, users and groups, require scopes that only a Compliance Access Key created in claude.ai can carry. Calling them with a Console Admin API key returns a 403 that names the scope the endpoint family requires. For files and chats, that's `read:compliance_user_data`. Have the primary owner or an organization owner create a Compliance Access Key with it. Standalone Claude Console organizations, which have no parent, can't create one.